**Q: Am I stuck with a 50/50 split between the model grade and the syntax grade? For my Claude code-generation prompt, unparseable output is the bigger problem.**

You aren't stuck with it. The basic way to combine the two graders in a prompt evaluation is a plain average:

```python
score = (model_score + syntax_score) / 2
```

That formula treats two things as equally important: content quality, which `model_score` from the model grader measures, and technical correctness, which `syntax_score` from the code grader measures. Averaging is only a simple starting approach, and you can adjust the weighting to reflect what matters more for your use case. If parse failures hurt you most, give the syntax score more weight. If the quality of the content is your priority, shift weight toward the model score.